# HIPAA and ZDR in Claude Managed Agents: Same Cause, Different Exceptions

Claude Managed Agents, Anthropic's managed agent harness (in beta), carries a status of "not eligible" under two data handling arrangements: HIPAA and Zero Data Retention (ZDR). The two rulings share a cause and differ in scope.

| | HIPAA | Zero Data Retention |
| --- | --- | --- |
| Status | Not eligible | Not eligible |
| Exception | None stated; the status covers all sub-features | Self-hosted Managed Agents under Legacy ZDR |

The cause is statefulness. A session, which is a running agent instance performing a task, keeps its state server-side by design. For that reason Managed Agents does not currently qualify for ZDR or for coverage under a HIPAA Business Associate Agreement (BAA).

The ZDR exception follows from where the data lives. With self-hosted Claude Managed Agents, the whole service runs on your infrastructure, and you are the one storing conversation history, sandbox state, and outputs. The HIPAA column offers no counterpart, since every Managed Agents sub-feature is listed as ineligible.

Both statuses apply to `/v1/agents`, `/v1/sessions`, and `/v1/environments`. An integration that calls any of the three is working under these terms.

Ineligibility leaves deletion in the developer's hands. Sessions can be deleted through the API at any time. Uploaded files can be deleted at any time as well, but that is a separate action, so a full cleanup involves both.